**`GET /v1/compliance/apps/sessions/local`: entry condition and unavailable messages**

`GET /v1/compliance/apps/sessions/local` is the Compliance API list of Claude Enterprise sessions run on users' machines. A session qualifies only when at least one of its Claude API calls was captured. One that finished before capture started for the organization has no such call and is left out. Qualifying says nothing about completeness: individual messages within a listed session can be marked unavailable, for example when Anthropic's data-handling policies withhold their content.